Roots, the local files and folders granted to a Model Context Protocol (MCP) server, can reach Claude by two routes. The first is through tools: Claude calls a tool such as `list_roots` to see which directories it can access. The second is to inject the roots directly into prompts. This choice of delivery method is the flexibility benefit of roots.